The owner of a design agency has five requests from staff on his desk: shorten one email, keep all of a client's briefs in one place, apply brand rules reliably, read files from Google Drive, and hand test generation to a separate worker. He wants to match each to the right Claude tool.

The "Best for" row in the comparison table of Anthropic's "Skills explained" guide (March 5, 2026) sorts them. Prompts are best for quick requests, like the email. Projects, workspaces with a knowledge base, are best for centralized context, like the briefs. Skills, folders of instructions and resources, are best for specialized expertise, like the brand rules. MCP, the Model Context Protocol, is best for data access, like the Drive files. Subagents, assistants with their own context windows in Claude Code and the Claude Agent SDK, are best for specialized tasks, like test generation.